**API key source values reported at session init**

`ANTHROPIC_API_KEY`, `apiKeyHelper`, `/login managed key` and `none` are values that the `system/init` message reports for the source of a session's API key in the Claude Agent SDK for TypeScript. The type definition was brought in line with what is actually reported in release 0.3.234, which included these four values. The type that holds them is called `ApiKeySource`.